**Claude Code version upgrades behind an LLM gateway**

A Claude Code version upgrade can change how the tool behaves for an organization's developers even when nothing at the LLM gateway has been edited. An LLM gateway is a service the organization runs that takes Claude Code's requests and forwards them to a model provider. It does not set all of Claude Code's behavior, because some of that behavior is built into the version installed on each machine. Moving developers to a new release replaces those built-in parts, and the effect can reach the whole deployment.